Malpractice defense, continuity at handoff, pattern visibility and client file retention are the four purposes offered for logging each client contact in a law school clinic. On malpractice, the argument is that saying "we communicated X on date Y" requires a record behind it. On retention, clinics are said to have obligations, and the log counts toward the complete client file. These reasons come from the README of the `client-comms/` folder in Anthropic's `legal-clinic` plugin, Claude for Law School Clinics.